# Decision guide: classifying an item in the gap tracker

The gap-surfacer skill in Anthropic's claude-for-legal regulatory-legal plugin sorts regulatory items by `gap_type` and by report bucket. These questions lead to the right placement.

**Is the item pre-rule?** If the team is weighing whether to comment on an advance notice (ANPR) or notice of proposed rulemaking (NPRM), use `comment-decision`. The `due` date is the comment deadline and the reminder typically comes 21 days ahead, a tighter cadence than for compliance gaps because windows for drafting comments are short. Other not-yet-final items are `watch`. Neither type is a compliance gap, and both go in their own status-report bucket so counsel can separate what needs fixing from what needs monitoring.

**Is the rule's status verified?** It is not if policy-diff set `status_verified: false`, or if the rule is over 12 months old or past its applicability date without currency confirmation. Such an item must never be called Overdue, since that label asserts a missed binding deadline. Mark it "Review needed", state how many days late it would be if the rule is in force as published, advise verifying before escalation, and route it to `watch`, away from the overdue and due-soon buckets.

**How does existing policy compare with the requirement?**

- It touches the topic but falls short: `partial`, needing an amendment.
- It contradicts or silently omits the requirement: `full`, needing a rewrite or new section.
- No policy covers it: `new-policy`, needing a draft.
- It already covers the requirement: `none`, kept for the audit trail with no auto-reminder.

The first three typically get a reminder 30 days before the due date. If `none` is the most common answer, the diff is probably pointed at the wrong policy.